The integer field `transparency_log_leaf_index` gives an `anthropic_access` event's position in the organization's transparency log (beta), an append-only, signed record of Access Transparency events. Positions are zero-based, so an event with the value below is the 42nd entry. The field is present whenever the event has a leaf in the log and absent otherwise.

```json
"transparency_log_leaf_index": 41
```